Plugin marketplace git URLs no longer needed a `.git` suffix after Claude Code 2.1.72, released March 10, 2026. That version added support for marketplace URLs written without the suffix. Azure DevOps and AWS CodeCommit were the two hosts named as the cases this support served.